An Intuit Accountant Suite account can be created for free, according to the Claude marketplace listing for the Intuit Accountant Suite connector. The offer is addressed to anyone who does not already have such an account. The connector itself is built for accounting and bookkeeping firms and lets them categorize, reconcile, close and report on QuickBooks client books from Claude.